Dana runs a small wealth management practice and has a first meeting next week with a couple who recently sold their dental office. She wants a polished document that explains how her firm would manage their money and what it would cost.

The investment-proposal skill is written for this job. It belongs to the meeting-prep-agent plugin in Anthropic's GitHub repository anthropics/financial-services, in the file `plugins/agent-plugins/meeting-prep-agent/skills/investment-proposal/SKILL.md`. The skill creates professional investment proposals for prospective clients and covers four things: the firm's approach, the proposed allocation, the expected outcomes and the fee structure. It is meant for pitching new clients, as Dana is doing, or for presenting a new investment strategy. The repository's README warns that its agents draft work for review by a qualified professional and do not make investment recommendations.